**Giving Claude feedback**

Feedback is what a user tells Claude after reading an answer, and giving it is one of the principles for getting a helpful result. It can take three forms: follow-up instructions, clarifications, or a request that Claude rewrite the answer. After an unhelpful reply, a user might add the instruction "Include two examples," clarify with "I meant the 2023 figures," or say "Please rewrite that answer."